`$event->error?->message ?? 'unknown'` reads the description from a `session.error` event of Claude Managed Agents in the PHP SDK (beta namespace). The nullsafe `?->` covers an absent error object, and `??` supplies `'unknown'` when no message is available. Handling the event amounts to printing it. The streaming loop then moves on to the next event, as its exits are tied to the status events `session.status_idle` and `session.status_terminated`.

```php
if ($event->type === 'session.error') {
    printf("\n[Error: %s]", $event->error?->message ?? 'unknown');
}
```